Networking settings for a Claude Managed Agents (beta) session come from its environment. The value `{"type": "cloud", "networking": {"type": "limited", "allow_package_managers": True}}` describes a cloud environment whose networking is limited and where package managers are allowed. In Python, that dictionary is the `config` argument, given alongside a label such as `name="weather-env"`. A session picks the environment up by receiving its `id` as `environment_id`. The method that takes `name` and `config` is `client.beta.environments.create`.